**I'm brand new to Claude Code in the desktop app. There's one file I really want Claude to look at. How do I point it there?**

Type `@` followed by the file's name in the prompt box of the Code tab. The `@filename` form pulls that specific file into the conversation. If your file is called `parser.py`, you might write:

```
Add tests for the main function in @parser.py
```

This is worth making a habit, because the more context Claude has, the better the results. The prompt box is the field where you type requests in a session, which is a conversation with Claude about your code. The Code tab of the Claude desktop app requires a Pro, Max, Ultra, Team, or Enterprise subscription.